**Added by default and Required**

**Added by default** and **Required** are the **Default access** options an Owner chooses between when giving a member's published skill or plugin to a whole Claude Team or Enterprise organization. **Added by default** lets members turn the skill or plugin off. **Required** keeps it on. In organizations whose settings have one **Plugins & skills** page, the Owner chooses between **Installed by default** and **Required** instead.